**Q: We've already got a batch transcription flow for Zoom, and now we want to process audio live during meetings. That's basically the same workflow, just faster, isn't it?**

The Zoom plugin's guidance says otherwise. In the partner-built Zoom plugin for Claude, in Anthropic's `anthropics/knowledge-work-plugins` repository, the `/build-zoom-bot` skill names "Treating batch transcription and live media as the same workflow" as the first of three common mistakes in building Zoom bots. The skill's position is that the two are distinct workflows, so an existing batch flow should not be assumed to carry over to live processing. For your live project, the skill covers real-time media and transcript handling, and it points to Zoom's Meeting SDK and RTMS as the core implementation path.